# Decision guide: Program Files or a per-user folder for Claude Desktop's OpenSSH client

An administrator who names a non-Microsoft OpenSSH client for Claude Desktop's SSH remote sessions on Windows, through the `sshClientPath` setting, has two places to install it. Both are for devices with one user only.

| | Program Files | Per user |
|---|---|---|
| Location | An `.exe` file under Program Files or Program Files (x86) | A file in `AppData\Local` under the signed-in user's profile folder |
| Minimum Claude Desktop version | 3.6556.1 | 4.4212.0 |
| Links and junctions | From 4.4212.0, the fully resolved path must stay in one of the two folders | The fully resolved path must be in that user's `AppData\Local` |
| Added condition on rights | None listed | Claude Desktop must run without administrator rights |

In either location, the client has to be OpenSSH 8.5 or later and accept the options that Claude Desktop passes. A current Git for Windows qualifies, and running the client with `-V` in a Command Prompt window prints its version.

**Choose Program Files wherever your packaging allows it.** Under `AppData\Local`, the user and any program running as the user can replace the client and the files that it loads. The user can then get around `sshClientPath` and `sshHostAllowlist`. A swapped client sees SSH passwords, including saved ones, key passphrases, and all that the session sends and receives.

**If you choose the per-user folder**, install the client and update the app first. A version before 4.4212.0 rejects the path, and every SSH connection on that device fails. Claude Desktop verifies where the client is but not who can write to its folder, so confirm yourself that no other user can.